**I'm building a token dashboard for Managed Agents. Which `usage` field means what, and why is `cache_creation` an object?**

`cache_creation` is an object because it splits cache-creation tokens by cache lifetime, into `ephemeral_5m_input_tokens` and `ephemeral_1h_input_tokens`:

```json
"cache_creation": {
  "ephemeral_5m_input_tokens": 2000,
  "ephemeral_1h_input_tokens": 0
}
```

The other token fields in a Claude Managed Agents (beta) session's `usage` are single numbers. `input_tokens` covers only uncached input across all model calls in the session. `output_tokens` is the total output across those calls. `cache_read_input_tokens` counts tokens read from the prompt cache. Label `input_tokens` as uncached input on your dashboard, because tokens served from the cache are reported in their own field.